**We're about to run a cleanup script that lists and deletes a pile of files through Claude's Files API. Could that interfere with our production traffic?**

It depends on which API that traffic uses. Files API requests have their own rate limit, separate from the Messages API rate limits, so the script's list and delete calls don't draw down your Messages API limits.

Other Files API traffic is a different matter. The Files API limit is set per organization and is shared across upload, list, retrieve, download, and delete operations. Your script's requests therefore count against the same limit as any uploads, retrievals, or downloads that production makes. Pace the cleanup so that it leaves room for those calls.